The test bot of a wedding-planning app was barred from creating, deleting and archiving anything, yet it keeps posting into live agent conversations. On Claude Platform on AWS the explanation lies in how routes map to IAM actions. The policy denied `aws-external-anthropic:Create*`, `Delete*` and `Archive*`, but writes to an existing session fall under `UpdateSession`, which none of those wildcards match. `UpdateSession` authorizes six routes:

```text
POST   /v1/sessions/{id}
POST   /v1/sessions/{id}/events
POST   /v1/sessions/{id}/resources
POST   /v1/sessions/{id}/resources/{id}
DELETE /v1/sessions/{id}/resources/{id}
POST   /v1/sessions/{id}/threads/{id}/archive
```

The bot can therefore still send events, add or delete session resources, and archive session threads. The developer closes those paths by adding `aws-external-anthropic:UpdateSession` to the deny.